**2.5x the speed for 2x the rate in Claude Code**

Paying twice the standard rate bought 2.5 times the speed under the fast mode pricing announced on May 28, 2026, in Claude Code 2.1.154, which was a fraction of what fast mode had cost before. For the hardest tasks, that release pointed users to `/effort xhigh`, in place of the default of high effort. Both the price and the effort default applied to the model that version introduced, Opus 4.8.